A support team has retired its old ticketing tool, and its administrator wants Claude in Slack to lose the login for it. He hesitates because the team depends on what Claude remembers and on its routines.

In Claude Tag, those credentials sit in a bundle, and deleting the bundle removes only the credentials in it. Memory, routines, and session transcripts stay. He opens the bundle's page and chooses **Delete bundle** from its menu, which revokes the credentials everywhere the bundle applied.

Three cautions go with the action. Running sessions may keep a revoked credential for a short window before the change propagates. If the bundle was a channel rule's only bundle, the rule's environment goes too. An Owner or a Claude Tag admin can delete a bundle, but only an Owner can delete one that a channel rule names.